The quote-build skill, which produces make-to-order quotes in Anthropic's Claude for Manufacturing plugin, names three metrics for itself: quote turnaround, hit rate and the unbid book. They are listed in its SKILL.md together with its chain position as the final step of Chain 1, the chain that runs from RFQ to quote.